**Two jobs that come with decrypting everything**

A vineyard group trusts its own gateway completely and decides that it may decrypt all traffic from the new link between Claude Enterprise and the cellar inventory servers. The developer expects the decision to create no extra work.

For an MCP tunnel in Claude Enterprise, this choice is called inspecting all connections. Use it only when the forward proxy is trusted with both tunnel tokens, the setup token and the connect token. It has two trade-offs.

First, the forward proxy needs WebSocket settings. Second, once the tunnel client's image trusts the proxy's certificate authority (CA), the proxy is able to send requests of its own to the vineyard's MCP servers. The answer to that second trade-off is to require OAuth on each MCP server. Because the proxy can read both tokens, the developer also revokes the setup token after setup.